A newly promoted product manager has just connected her company's chat workspace to Claude Cowork and is staring at an empty prompt box, unsure what to ask first.

She is using the Slack plugin, which links Claude Cowork to a Slack workspace through the official Slack MCP server, and its marketplace listing suggests prompts to try. To catch up on one channel, there is "Summarize the latest activity in #product". For locating earlier conversations on a topic, it offers "Find discussions about Q3 planning". When news needs sharing, the example is "Draft an announcement about the new release". Her morning report is covered by "Generate my standup update from yesterday's activity". To review two channels together over a week, the listing proposes "Create a digest of #eng and #sales this week".

All five are written in ordinary language, since the plugin is meant for natural interaction with channels and conversations.